**In the 3-statement-model skill, what sits on the asset side, and where does each number come from?**

The formula reference of the 3-statement-model skill (model-builder plugin, anthropics/financial-services) lists five asset lines:

```
ASSETS
  Cash (from CF ending cash)
  Accounts Receivable (from WC)
  Inventory (from WC)
  Total Current Assets
  
  PP&E, Net (from DA)
  Deferred Tax Asset - NOL (from NOL schedule)
  Total Non-Current Assets
  Total Assets
```

Current assets are Cash, taken from ending cash on the cash flow statement (CF), plus Accounts Receivable and Inventory, both from the working capital (WC) schedule. Non-current assets are net PP&E, from the depreciation and amortization schedule (DA), and the deferred tax asset for net operating losses (NOL), from the NOL schedule.